The Claude Code SDK is cited in Anthropic's guide "Scaling agentic coding across your organization" as an example of an agentic coding platform that teams build upon. As of August 2025, the date of the guide's insights, Anthropic reported that teams were building specialized agents on top of such platforms. The result was domain-specific AI assistants that understand each team's unique technical challenges and business requirements.